Output like `{ "input_tokens": 2188 }` tells you the estimated input size of a PDF plus a short instruction before Claude processes either. Getting such a figure in Python takes three steps: read the file in binary mode, encode it as a base64 string, and wrap it in a `document` block with media type `application/pdf`. The Anthropic SDK method `client.messages.count_tokens` then does the counting, here for Claude Opus 5.6:

```python
import base64
import anthropic

client = anthropic.Anthropic()

with open("annual_report.pdf", "rb") as pdf_file:
    pdf_base64 = base64.standard_b64encode(pdf_file.read()).decode("utf-8")

document = {
    "type": "document",
    "source": {"type": "base64", "media_type": "application/pdf", "data": pdf_base64},
}
prompt = {"type": "text", "text": "List the key findings."}

response = client.messages.count_tokens(
    model="claude-opus-5-6",
    messages=[{"role": "user", "content": [document, prompt]}],
)
print(response.json())
```

The number varies with the file.